**I prefer explicit hostnames to blanket switches. In Claude Managed Agents, can `allowed_hosts` replace both boolean flags of the `limited` policy?**

It can replace one of them. For MCP servers you have a real choice: set `allow_mcp_servers: true`, or add every MCP server's domain to `allowed_hosts`. If you miss a domain, session creation fails with a 400 that names the blocked hosts.

For `packages` there is no such substitute. It requires `allow_package_managers: true`, and the request fails with a 400 otherwise, even when the registry is listed. The most explicit setup that uses both therefore looks like this:

```json
{
  "networking": {
    "type": "limited",
    "allow_package_managers": true,
    "allowed_hosts": ["mcp.example.com"]
  }
}
```

Here `mcp.example.com` stands for the agent's MCP server domain.